Thinking blocks are the parts of a Claude response that carry the model's thinking, and a developer may send them back in a later request. With Claude Sonnet 5.5, Anthropic restricts who can do that: the blocks can be sent back only from the account that produced them, or from a linked account. An account that is neither of these cannot send them back.